Two people may be needed to confirm that an MCP tunnel install in Claude Enterprise has landed on the certificate authority (CA) that setup added: whoever operates the install, and an Owner or Primary Owner with the tunnel's page open in claude.ai. The operator prints a value from the install, and the Owner checks it against the newly added CA. When they differ, every CA stays unrevoked and the next job is replacing the CA that setup created. The value being compared is the CA fingerprint.